`git.repository_skills` (`CMA_GIT__REPOSITORY_SKILLS`, default `true`) decides whether a self-hosted Claude Managed Agents server tells a session's agent to look for skills in the `.claude/skills` directory of the session's repositories. Agents can follow skills found there, so anyone able to commit to that directory can instruct the agent. Setting the value to `false` only removes the server's pointer: an agent that lists the repository's files can still find a skill and follow it.